The `instructions` field (`Instructions` in C# and Go) of Update Bundle changes a Claude Tag Bundle's instructions. Text replaces the current instructions with no trimming. An empty string or `null` in the JSON body clears them. If the field is left out, nothing changes. Update Bundle belongs to the Claude Tag API, in beta for Claude Enterprise organizations only.

```json
{"instructions": "Answer in short paragraphs."}
```